A freelance bookkeeper notices that an email thread with a prospective client has sat unanswered for most of a week. He wants a short nudge ready but never finds time to write one.

The `call-list` skill in Anthropic's Small Business plugin drafts a brief follow-up for any lead with an unanswered email older than 3 days. The draft is a "Re:" reply to the thread and follows this template:

```
Subject: Re: {thread subject}

Hi {first name},

{One sentence referencing prior conversation}. {One sentence with a clear next step or question}.

{Sign-off}
```

The body holds two sentences: one refers to the earlier conversation, and the other gives a clear next step or question. The bookkeeper receives it as a draft for approval, because the skill never sends emails automatically.